The HTTP connection pool in the Anthropic Ruby SDK belongs to the client instance, and its default size is 99. Pooling comes from the `connection_pool` gem, on top of the standard library's `net/http` transport. Two `Anthropic::Client` objects therefore have two independent pools. Because of this per-instance design, the recommendation in most settings is to construct the client once for the application and reuse it for Claude API calls.

```ruby
anthropic = Anthropic::Client.new # created once, with its own pool of 99 by default
```